Did the pause fail if the sessions look unchanged in the console? That conclusion doesn't follow on a self-hosted Claude Managed Agents server, where the label on the agent and the labels on its sessions can differ. The agent may read **Pausing…** or **Paused** while its sessions carry no matching label. What the console can show for those sessions, both during the pause's progress and after it completes, is **Idle**.